An empty namespace called `cma` is all that a furniture retailer's developer has created so far for a product-description agent. The cluster itself is ready, and the next command on the list is `helm install`.

That's too early. The `cma-sandboxes` Helm chart, which Anthropic publishes to run each Claude Managed Agents (beta) session in its own pod, expects three things in your namespace first:

- **Labels** for the Restricted Pod Security Standard.
- **A Secret** that contains the Managed Agents environment ID and the environment key.
- **A TLS certificate** for the dispatcher, the component that polls the environment's work queue and starts the pods.

These are separate from the cluster-wide prerequisites: the Agent Sandbox controller, gVisor nodes, and a network plugin that enforces NetworkPolicy. The install guide on GitHub has the setup steps per cluster type and also covers key rotation.